In `join-keys.md`, a reference of the Claude for Manufacturing `data-consolidate` skill, the ERP (enterprise resource planning system) is the source of truth for four join keys. Part number links product, production, quality and purchasing, with the ERP item master in NetSuite or Infor M3 as its reference. Production work order number links production run, output, quality results and cost; Infor M3 calls it the manufacturing order number. Sales order number links customer commitment, production and shipping; in Infor M3 it is the customer order number. Supplier ID / vendor number links purchase orders, incoming material and supplier quality.